The token exchange in Claude Tag federated agent access is the request sent to a connected authorization server's token endpoint to obtain an access token. It is a form-encoded `POST`. It doesn't follow redirects, and it must complete within about 10 seconds. These details are current behavior and may change, but an authorization server connected today needs to answer the exchange directly and within that time.